**Do I have to restructure my first request to open a message thread on the Claude API?**

Hardly. The first request keeps everything it has today: the whole conversation, plus `system` and `tools` if you use them. You add `"thread": {"type": "create"}` and the beta header `message-threads-2026-08-12`. In the Python SDK:

```python
import anthropic

client = anthropic.Anthropic()
first = client.beta.messages.create(
    model="claude-opus-5-6",
    max_tokens=1024,
    system="You help plan train trips.",
    messages=[{"role": "user", "content": "I need to get to Lyon."}],
    thread={"type": "create"},
    betas=["message-threads-2026-08-12"],
)
```

The API files the conversation, Claude's reply included, under that response's `id` (here `first.id`), which the next turn refers to. Storage is best-effort and the response doesn't confirm it, so keep your own copy of the messages.